Elena leads a small team on Macs and Linux laptops. She has a script that examines `rm` commands and needs Claude Code to call it before any such command executes in their project.

A Claude Code `PreToolUse` hook does this, because that event fires ahead of a tool call and can block it. On macOS or Linux the configuration is:

```json
{
  "hooks": {
    "PreToolUse": [
      {
        "matcher": "Bash",
        "hooks": [
          {
            "type": "command",
            "if": "Bash(rm *)",
            "command": "${CLAUDE_PROJECT_DIR}/.claude/hooks/block-rm.sh",
            "args": []
          }
        ]
      }
    ]
  }
}
```

The matcher limits the group to Bash calls and Monitor commands, and `if` limits the handler to subcommands matching `rm *`. Placed in `.claude/settings.json`, it applies to this project and can be committed. The script must be executable via `chmod +x`.